Suppose every Claude Code cloud session on your infrastructure needs a language toolchain prepared, resource limits placed around the child process, secrets exported for that particular environment, or short-lived credentials issued for whoever created the session. The runner of a self-hosted environment (Team and Enterprise, public beta) clones the repository, spawns Claude Code, and cleans up by default, and it can't perform this extra setup itself. The extension point for such per-session work is a wrapper script.